"Why can't the compiler find `Role.User` any more?" asks a developer whose C# kiosk app answers library visitors' questions through the Claude API. The error appeared with version 13.0.0 of the `Anthropic` package, the first to use API version `2026-10-21`.

In v12, `MessageParam` and `BetaMessageParam` were classes on which code set `Role` and `Content`. In v13 each one is a union of three classes, one each for user, assistant and system messages. The `Role` enums in `Anthropic.Models.Messages` and `Anthropic.Models.Beta.Messages` were removed. Name the class for the role and drop the `Role` assignment. The class converts to the union implicitly, so no cast is needed:

```csharp
// v12
Messages = [new() { Role = Role.User, Content = "Where are the atlases?" }],

// v13
Messages = [new UserMessageParam { Content = "Where are the atlases?" }],
```

The constructor form, `new UserMessageParam("Where are the atlases?")`, also works.